Research, plans, specs and notes worked out in a chat can be saved as pages that teammates review and edit in Notion. That is the claim made in the Claude marketplace for one of four key features, headed "Turn chats into docs." The product that offers it is the Notion connector, which links a Notion workspace to Claude.